`code_execution_20260120` is a version of the Claude API's code execution tool. With it or a later version, together with programmatic tool calling (code in the sandbox calling the request's other tools), Python interpreter state such as variable bindings persists across requests that reuse the same container. Claude Haiku 4.5 accepts this tool type, but neither programmatic tool calling nor this persistence is available on it, so it behaves like `code_execution_20250825` there.